`claudeInChromeDefaultEnabled` can get its value without a manual edit of `~/.claude.json`. Claude Code sets it when you turn Chrome on by default from the `/chrome` command, or when you answer the "Claude in Chrome extension detected" dialog. In `/config`, the key is listed as **Claude in Chrome enabled by default**. It controls whether interactive CLI sessions start with Chrome integration on.